**Q: Claude Code + GitLab CI + Google's Agent Platform. Which variables?**

Four CI/CD variables are required when the Claude Code job (the GitLab integration is in beta) authenticates to Google Cloud's Agent Platform through Workload Identity Federation:

- `GCP_WORKLOAD_IDENTITY_PROVIDER`: the provider resource name, without the `//iam.googleapis.com/` prefix
- `GCP_SERVICE_ACCOUNT`: the email address of the service account
- `GCP_PROJECT_ID`: your Google Cloud project ID
- `CLOUD_ML_REGION`: the Agent Platform region, for example `us-east5`

GitLab keeps project variables under **Settings** → **CI/CD** → **Variables**. `ANTHROPIC_API_KEY` is not on the list, because that key is for the Claude API and isn't used with Google Cloud's Agent Platform.